**Can I hand Claude a link to a picture? What's the block shape?**

Yes. The Claude Messages API supports a `url` source type for images alongside `base64`. Add an `image` block to the `user` message's `content` array, set the source's `type` to `url`, and give the address in the `url` field. A `text` block in the same array holds your question. With the Python SDK and Claude Opus 5.6:

```python
import anthropic

message = anthropic.Anthropic().messages.create(
    model="claude-opus-5-6",
    max_tokens=1024,
    messages=[{
        "role": "user",
        "content": [
            {
                "type": "image",
                "source": {
                    "type": "url",
                    "url": "https://platform.claude.com/docs/images/vision-example.jpg",
                },
            },
            {"type": "text", "text": "What is in the above image?"},
        ],
    }],
)
print(next(block.text for block in message.content if block.type == "text"))
```

Your code does no encoding in this version. Supported image media types are `image/jpeg`, `image/png`, `image/gif`, and `image/webp`.